**Q: I support a few developers at the office whose Claude Code updates keep getting cut off midway or timing out. What should I have them do?**

The same steps cover both `The connection dropped while downloading the update` and `Download timed out: exceeded the total deadline`. Start by having them run `claude update` again, and for the timeout message, from a faster or less throttled network. If your office network only allows traffic through a proxy, they need `HTTPS_PROXY` set before they launch the installer or `claude update`. When a corporate proxy repeatedly closes the transfer, the fix lies with your network team: ask them to let the complete download from `downloads.claude.ai` through.